**What the new thread contains after an automatic resend**

After a conversation on the Claude Messages API has been resent on your behalf, the async tool results in the new message thread (beta header `message-threads-2026-08-12`) match what your code supplied the first time. A running result for an unfinished call goes out again in its original form, and so does a late result for a finished one. This holds for replays performed by the SDK's thread helper.